**I assumed whatever our bootstrap server sends to Claude Desktop on 3P applies right away, yet users get asked to approve Google Cloud and Foundry settings. Why?**

These keys are labeled "Consent required":

- `inferenceVertexCredentialsFile`
- `inferenceAnthropicGoogleCloudProjectId`
- `inferenceAnthropicGoogleCloudWorkspaceId`
- `inferenceFoundryResource`
- `inferenceFoundryBaseUrl`
- `inferenceFoundryTenantId`
- `inferenceFoundryClientId`

A value that a bootstrap server (a server that returns configuration to the app) delivers for one of them applies only after the user approves it. The exception is when machine-scoped device management set that server's address. The `trustBootstrapDelivery` key overrides that default. A value set in an MDM profile, the local configuration file or the Enterprise Admin Console needs no approval.